According to the clinical-trial-protocol skill in Anthropic's anthropics/healthcare repository, follow-up goes on after a participant discontinues the study intervention. Adverse event monitoring continues for 30 days after the last dose, or longer for devices and long-acting agents. Scheduled visits continue per the protocol's Schedule of Activities, as do primary and secondary endpoint assessments. Survival status is still collected if survival is an endpoint. An end-of-treatment visit is completed, and the reason for discontinuation is documented in the electronic case report form (eCRF).